How will a theater company's stage-management agent know where its cue notes live, or whether it may edit them? The developer is about to generate a block of folder paths and permissions and splice it into the prompt for each production.

That code isn't needed in Claude Managed Agents when the notes sit in memory stores (public beta), persistent collections of text documents attached through `resources[]` at session creation. The platform automatically injects a short description of each mount into the system prompt. The description covers the store's name, its path under `/mnt/memory/<store-name>/`, the `instructions` given for this session and the access level, `"read_write"` or `"read_only"`. The agent therefore knows that each store exists without the developer mentioning it. Production-specific guidance goes in `instructions`, up to 4,096 characters.